**Need a Python helper to drop a customer token where the agent can read it**

*Linked billing (Claude Platform OAuth beta). I have the access token and its expiry inside the sandbox. Working example?*

Run this in the sandbox, as the agent's user:

```python
import json
import os
import tempfile
from pathlib import Path


def write_credentials_file(
    config_dir: Path, profile: str, token: str, expires_at: int
) -> None:
    credentials_dir = config_dir / "credentials"
    credentials_dir.mkdir(mode=0o700, parents=True, exist_ok=True)
    body = {"type": "oauth_token", "access_token": token, "expires_at": expires_at}
    handle, temporary_path = tempfile.mkstemp(dir=credentials_dir)  # mode 0600
    with os.fdopen(handle, "w") as temporary_file:
        json.dump(body, temporary_file)
    os.replace(temporary_path, credentials_dir / f"{profile}.json")
```

It creates the `credentials` directory with mode `0700`, dumps the JSON into a `0600` temporary file in that same directory, and swaps it in as `<profile>.json`. The rename means the agent never reads a partial file. Pass a token with more than 30 seconds left before `expires_at`.